`remote_sessions_not_enabled` is one of the HTTP 403 error codes documented in the Claude API beta reference. Its meaning is that remote sessions are not enabled for the organization. The error has a `details` field of type `BetaRemoteSessionsNotEnabledErrorDetails`, an object whose single listed field states the code again:

```json
{"error_code": "remote_sessions_not_enabled"}
```